**Decision guide: which context offers which operation in the Claude Agent SDK email agent demo**

The undated UI state proposal for the email agent demo defines three TypeScript context objects, the interfaces through which actions, listeners and components reach the rest of the system. The proposal's checklist is unchecked, so the `uiState` additions and `ComponentContext` are planned items.

**Reading or writing UI state.** Any of the three works. Each exposes `uiState.get<T>(stateId)`, which may resolve to `null`, and `uiState.set<T>(stateId, data)`.

**Sending mail or posting chat messages.** These belong to `ActionContext`, which lists `sendEmail`, `addUserMessage`, `addAssistantMessage` and `emailAPI`. It also has `log`, `notify` and `callAgent`, which takes `AgentOptions` and returns `Promise<StructuredOutput>`. All of these existed before the proposal, and `uiState` is the single addition.

**Changing a message's status.** `ListenerContext` has `archiveEmail`, `starEmail`, `unstarEmail`, `markAsRead` and `markAsUnread`, each called with an `emailId`. Its `addLabel` and `removeLabel` take an `emailId` and a `label`. Listeners can use `callAgent` and `notify` too, and again only `uiState` is new. The proposed listing of `ListenerContext` has no `log` member.

**Starting an action from component backend code.** `ComponentContext`, intended for backend operations, provides `triggerAction(templateId, params)`, which returns `Promise<ActionResult>`. It also offers `log(message, data?)`. It lists no `callAgent`.

**Showing a notification with a severity.** Only the `ComponentContext` version, `notify(message, type?)`, accepts a type: `'info'`, `'success'`, `'warning'` or `'error'`. On `ActionContext` and `ListenerContext`, `notify` takes the message alone.